`context-management-2025-06-27` is the beta name that the anthropics/commerce-agents runtimes send on requests carrying `clear_tool_results_above_tokens`, the field that turns on server-side clearing of old tool results. The runtimes pass the name through the SDK's `betas` parameter, which becomes the `anthropic-beta` header. On the Bedrock Invoke API it also goes into the request body's `anthropic_beta` list. A gateway placed in front of the API has to let that header through.